**Cheaper requests without a thinking off switch**

On Claude Opus 5 or Claude Opus 4.8, an application could save tokens by sending `thinking: {type: "disabled"}`. Adaptive thinking, where the model decides when and how much to think, is always on for Claude Fable 5.2, and the field has to go. Two related edits follow: `max_tokens` must now allow for thinking as well as the reply, and parsing should pick blocks by `type` because `thinking` blocks come first. For reducing spend, the remaining lever is a lower level of the `effort` parameter.